**`CLAUDE_CODE_PLUGIN_DIR_WATCH`**

`CLAUDE_CODE_PLUGIN_DIR_WATCH` controls a reloading behavior in Claude Code's headless sessions. Since version 2.1.321, a headless session reloads the mods in `.claude/skills` when their files change. Setting the variable to `0` turns that reloading off:

```bash
CLAUDE_CODE_PLUGIN_DIR_WATCH=0
```

Without this setting, the headless session reloads those mods on a file change.